**Q: Suppose a Zoom webhook simply never shows up. There's no error to catch, so how would the system in the Zoom plugin's architecture even notice, and what does it do then?**

It notices through reconciliation lag, meaning a meeting's stored state has fallen behind. The fallback matrix in the Zoom plugin's reference "Distributed Meeting Creation and Event Processing with Fallbacks" (anthropics/knowledge-work-plugins) lists "Detect via reconciliation lag" as the primary response to a missing webhook event. The fallback is to poll the Zoom REST API and repair the projection, the stored view of the meeting built from events. The reference's example poller, `reconcileMeetingState`, fetches the meeting as shown here, then merges the returned status and topic into the stored state:

```ts
const res = await fetch(`https://api.zoom.us/v2/meetings/${encodeURIComponent(meetingId)}`, {
  headers: { Authorization: `Bearer ${token}` },
});
```